A consistent foundation for AI-powered financial operations is the stated reason for one capability in a finance product on the Claude Marketplace. The approach described in the listing is to link financial information held in enterprise resource planning systems (ERPs), applications and systems. This capability goes by the heading "Unify financial data," and the vendor claiming it is BlackLine.